An account identifier arrives at a developer's app after a Claude login, along with the user's email address and name when the app requested them. To get there, the user picks Claude on the login page or in the connector, signs in, reads the app's name and request on Claude's approval page, and approves. The browser then goes back to the developer's server. In Sign in with Claude (beta), those details come in a signed ID token.